**Who is ready to build semantic tool search**

A developer who can work with Python functions, dictionaries and basic data structures, and who understands the basics of how Claude uses tools, has the background needed to build a search that finds tools on demand through embeddings. Anyone new to Claude tool use is advised to go through the Tool Use Guide beforehand. These are the stated knowledge requirements of the Claude Cookbook recipe "Tool search with embeddings".